The secretary of a neighborhood association likes the automatic minutes from the group's Zoom meetings but complains that they never show who said what. The volunteer who maintains the bot wonders whether each person's voice can arrive separately.

The Zoom plugin's Linux transcription bot guide (partner-built/zoom-plugin in anthropics/knowledge-work-plugins) shows a callback for this: `onOneWayAudioRawDataReceived(AudioRawData* data, uint32_t node_id)`. It delivers per-user audio, and the `node_id` argument identifies the speaker. The guide marks it as optional and meant for speaker diarization, which means attributing speech to individual speakers. It sits in the same audio delegate class as `onMixedAudioRawDataReceived`, the callback that carries the combined meeting audio.

```cpp
void onOneWayAudioRawDataReceived(AudioRawData* data, uint32_t node_id) override {
    // Per-user audio (optional - for speaker diarization)
    // node_id identifies the speaker
}
```

In the guide's example the body holds only these comments, so the volunteer has to write the per-speaker handling.